**Getting a 400 from `ant` on Claude Sonnet 4.6 through Amazon Bedrock. Credentials and region look right. What else could it be?**

Check the API version. The `ant` CLI sends API version `2026-10-21` unless told otherwise, and Claude models numbered 4.6 or lower don't support that version on Amazon Bedrock. Requests to them that carry it can return a 400 error. Claude Sonnet 4.6 is in that group, along with models such as Claude Opus 4.6 and Claude Haiku 4.5.

To call one of these models on the `bedrock-runtime` endpoint with `ant`, pass the request body on stdin and set the version field in it:

```json
"anthropic_version": "bedrock-2023-05-31"
```

Use an inference profile ID for the model as well, such as `global.anthropic.claude-sonnet-4-6`.